**Q: What can I actually do with chat files through the Claude Compliance API? Is there a list of endpoints?**

The chat Files resource in the Claude Compliance API has three endpoints, and each one identifies the file by its `claude_file_id`:

```
GET    /v1/compliance/apps/chats/files/{claude_file_id}
DELETE /v1/compliance/apps/chats/files/{claude_file_id}
GET    /v1/compliance/apps/chats/files/{claude_file_id}/content
```

The first returns the file's metadata without its content. The second deletes the file permanently, and that deletion cannot be undone. The third downloads the file's binary content. Metadata retrieval and deletion share one path and differ only in the HTTP method, while the download adds `/content` to the end of that path.